Workspaces in the Anthropic API Console group related resources. Anthropic's September 10, 2024 announcement names three kinds of resources that a developer can organize this way: API keys, usage data, and settings. They are arranged into logical groups, and the groups can align with the developer's projects or with environments such as development, staging, and production.